**Q: I assumed scVI only gives you a batch-corrected embedding, and that comparing gene expression between cell types needs some other tool. Is that right?**

No. According to the scRNA-seq integration reference in the scvi-tools skill of Anthropic's bio-research plugin, scVI provides differential expression that accounts for batch effects. scVI is the unsupervised model that the reference uses to integrate single-cell datasets, and its trained model object has a `differential_expression` method. You name the grouping with `groupby` and the two groups to compare with `group1` and `group2`. The reference's example groups by cell type and compares T cells with B cells:

```python
de_results = model.differential_expression(
    groupby="cell_type",
    group1="T cells",
    group2="B cells"
)
```